**Q: Did adopting Claude change how Mid-Ohio Food Collective thinks about hunger?**

Nick Davis, the Ohio food bank's Chief Innovation Officer, says it changed the pace of the work and left the organization's beliefs as they were. In Anthropic's case study he described hunger as a matter of income and root causes, and software as the means of addressing it household by household. His full statement was: "Hunger is an income and root cause problem, and software is how we get at the problem one household at a time. Claude did not change what we believe. It changed how fast we can act on it."